Whenever a release of her plant-care chatbot goes out, a developer emails her Anthropic contact to ask whether any employee there has opened the conversations, then pastes the replies into a spreadsheet. The chatbot runs on the Claude Messages API.

Access Transparency replaces the spreadsheet. It produces an audit record of human access to an organization's data by Anthropic personnel and delivers that record through the Compliance API. Once it is enabled, each time an Anthropic employee views retained covered content, such as a prompt or response sent through the Messages API, an `anthropic_access` activity is written to the organization's Compliance API Activity Feed.

The feature is available to eligible customers only. She can learn whether her organization qualifies from its contract terms or from her Anthropic account representative.